**I assumed `agent` in a Managed Agents deployment run was just an ID string, and my code broke. What is it really?**

It is an object. In a response from the Claude API's beta Get Deployment Run endpoint (`GET /v1/deployment_runs/{deployment_run_id}`), which returns the record of a single deployment execution, the `agent` field holds three keys: `id`, `type` and `version`. The `type` is `"agent"`. Here is the value from the example response:

```json
{
  "id": "agent_011CZkYqphY8vELVzwCUpqiQ",
  "type": "agent",
  "version": 1
}
```

To get the string you were expecting, read the `id` inside `agent`. The `version` key sits beside it and is the number `1` in this example, so the run identifies the agent by both ID and version.